**How should a Ruby MCP server log?**

*Q: Experienced Rubyist, first MCP server. What's the recommended way to emit log lines?*

A: Use a logging library that writes to stderr or to files. Ruby's `logger` library pointed at `$stderr` does the job for a Model Context Protocol (MCP) server:

```ruby
# Bad (STDIO)
puts "Processing request"

# Good (STDIO)
require "logger"
logger = Logger.new($stderr)
logger.info("Processing request")
```

The destination matters when the server uses the STDIO transport: `puts` goes to stdout by default, and stdout output corrupts the JSON-RPC messages. Passing `$stderr` to `Logger.new` keeps log lines out of that stream. HTTP-based servers can log to standard output safely, since it doesn't interfere with HTTP responses.